The LogMeIn Resolve connector for Claude handles helpdesk work in Resolve, an endpoint management platform for IT teams. Its Claude marketplace listing says it can read the ticket queue, draft updates and open tickets with the right service and priority already set. The helpdesk tools include `create_helpdesk_ticket`, `add_helpdesk_ticket_comment`, `get_helpdesk_ticket`, `get_helpdesk_ticket_history` and `get_helpdesk_services`.